`system`, the prompt argument of `client.beta.agents.create(...)` in the Python SDK, can carry the delegation instructions for a Claude Managed Agents (beta) coordinator whose roster contains `{"type": "self"}`. The coordinator decides by itself when to use its delegation tools, and the prompt guides that choice. A workable instruction names the trigger (independent sub-questions), the unit of work (one self-contained task per copy) and the closing steps (verify, then combine).

```python
system="You are a research assistant. When a request splits into independent sub-questions, delegate each to a copy of yourself, one self-contained task per copy, then verify and combine their reports."
```